The math worksheet outline in Anthropic's `k12-lesson-differentiation` skill fixes the order of a student page. It opens with a title of the form `# [Group A / Group B / Group C] — [Lesson Title]`, followed by lines for name and date. A Vocabulary section with sentence supports comes next, then the problems, then any add-ons that belong to a single tier. The page closes with "If you finish early" and, last of all, "Reflect".